**`AskUserQuestion` in the Claude Code VS Code extension**

`AskUserQuestion` is the render site for the dialog Claude opens to ask the user a question. In the VS Code extension, the chat panel keeps its own question card there and draws a Claude Code mod's elements above it. Props that the mod's `ui.render` hook passes to `next` don't change the card. The returned tree holds the reference from `next(e)` exactly once, below the mod's elements.

```javascript
on('ui.render', { component: 'AskUserQuestion' }, async ($, e, next) => {
  const { Box, Text } = $.ui.resolve(e)
  const theirs = await next(e)
  return Box({ flexDirection: 'column', children: [Text({ children: ['A note'] }), theirs] })
})
```